Ten minutes before a client call, a consultant uploads an improved version of her proposal-formatting skill to her firm's Claude Enterprise organization. She tries it immediately and gets the old layout, so she suspects the upload failed.

The likely cause is skill and plugin security scanning, the Enterprise plan feature that checks skills and plugins for signs of misuse. A new skill or plugin can't be used until its scan passes or ends in a warning, and an update follows the same rule. If the skill or plugin says the previous version is still available, members keep using that version until then, which explains the old layout.

While the scan runs, the skill is marked **In review**, and scans usually take 1–2 minutes. Had this been a brand-new skill with no earlier version, she would simply have had to wait for a pass or a warning.